How much of the network should an agent's cloud sandbox see? The guidance for Claude Managed Agents (beta) is the smallest amount that lets the agent do its job, with a regular audit of whatever has been allowed. If the agent needs only `api.example.com`, that is the only host to open. In configuration terms, set the environment's `networking` type to `limited` and write the host out in `allowed_hosts`, as in `["api.example.com"]`.